"What does a traced Claude call even look like?" asks a freelancer writing a poetry-feedback tool in Python. She has no monitoring account yet and just wants to see the output on her laptop.

The Anthropic SDK emits OpenTelemetry spans, which are trace records, to the tracer provider that her program registers. A tracer provider creates spans and passes them to an exporter, and a console exporter simply prints them. After `pip install --upgrade anthropic` and `pip install opentelemetry-sdk`, she runs:

```python
from anthropic import Anthropic
from opentelemetry import trace
from opentelemetry.sdk.trace import TracerProvider
from opentelemetry.sdk.trace.export import ConsoleSpanExporter, SimpleSpanProcessor

provider = TracerProvider()
provider.add_span_processor(SimpleSpanProcessor(ConsoleSpanExporter()))
trace.set_tracer_provider(provider)

client = Anthropic()

message = client.messages.create(
    model="claude-opus-5-6",
    max_tokens=1024,
    messages=[{"role": "user", "content": "Comment on this haiku."}],
)
print(message.content)
```

The client is a plain `Anthropic()` with no tracing arguments. Her single call prints one span named `anthropic.messages.create`.